Billions of input tokens inside two weeks is what a production-scale code port can consume, according to the README of the Claude Code Migration Kit (GitHub: anthropics/code-migration-kit-with-claude-code). Rate limits affect the schedule and leave the method alone. The kit's process is said to work at any limit, while standard API limits spread the identical steps across more wall-clock time.